**A first MCP server to practice on**

When you test the Model Context Protocol (MCP) setup flow in Claude Code for the first time, a server with no sign-in and nothing special to configure keeps the exercise simple. One hosted server fits that description, and once connected it lets Claude run full-text searches across the Claude Code docs. It is the Claude Code documentation MCP server, and its URL is `https://code.claude.com/docs/mcp`.